GIS Cloud's listing in the Claude marketplace includes a sample analysis prompt and a sample end-to-end prompt. The analysis example reads: "Find every parcel within 200 meters of the flood zone, then list the ten largest by area." The end-to-end example, framed as a single ask, reads: "Map last month's bridge inspections, flag anything rated poor, and generate a PDF report with the inspector photos and notes."